**Q: My Claude Managed Agents coding agent has no reason to browse. Can I keep the standard toolset on but drop search and fetch?**

Yes. In the Python SDK, the `agent_toolset_20260401` entry in `tools` takes a `default_config` that enables the toolset by default, plus a `configs` list for individual tools. Set `enabled` to `False` for `web_fetch` and `web_search` in that list:

```python
agent = client.beta.agents.create(
    name="GitHub Agent",
    model="claude-opus-5-6",
    tools=[
        {
            "type": "agent_toolset_20260401",
            "default_config": {"enabled": True, "permission_policy": {"type": "auto"}},
            "configs": [
                {"name": "web_fetch", "enabled": False},
                {"name": "web_search", "enabled": False},
            ],
        },
    ],
)
```

This example also sets the default permission policy to `auto`. Keeping both web tools off is the recommended setup unless the job needs the web. They run on Anthropic's servers, and neither `unrestricted` networking nor a self-hosted environment limits them.